**Manual pagination in the Anthropic Java SDK**

Manual pagination gives the application access to each page of Claude API list results and leaves the request for the next page in its hands. In the Anthropic Java SDK, `page.items()` holds the entries on the current page, `page.hasNextPage()` reports whether another page exists, and `page.nextPage()` fetches it. Here the pattern is applied to message batches:

```java
BatchListPage page = client.messages().batches().list();
while (true) {
    for (MessageBatch batch : page.items()) {
        System.out.println(batch);
    }

    if (!page.hasNextPage()) {
        break;
    }

    page = page.nextPage();
}
```